**`acme/api` became `acme/api-v1` on GitHub and a new repo grabbed `acme/api`. When would my Claude Tag Bundle update take `acme/api` instead of erroring?**

Provided you're allowed to add the new repository, Update Bundle Repositories (Claude Tag API, beta, Claude Enterprise only) accepts the former name in these rename cases:

- The request also contains the current name, as in `["acme/api", "acme/api-v1"]`.
- The list holding the repository changed after the rename, so the Bundle already stores `acme/api-v1`.
- The repository was renamed twice with no update to its stored name in between, and the name you send is the middle one.

Once accepted, `acme/api` grants access to the repository that took the name. If you left the renamed repository out, it is removed from the list.